"Build your coalition" is one of the pilot-phase recommendations in Anthropic's financial services guide to building autonomous AI agents. It advises a financial institution to partner with 2-3 senior users who will champion the pilot project. The guide gives its reason directly: "Their feedback and credibility matter more than perfect technology." The recommendation belongs to Phase 1 of the guide's implementation roadmap, in which the institution proves value with a pilot.